Claude Corps, the program that embeds AI-trained, early-career fellows in nonprofit organizations, is run by Anthropic with two partners: CodePath and Social Finance. Anthropic describes the program as fitting into a broader commitment of its own, which is to extend AI's benefits beyond the tech sector.